Where does the record go once an administrator on Claude Platform on AWS accepts the Business Associate Agreement (BAA) that accompanies HIPAA readiness? Anthropic emails it to the address entered at account setup. One exception applies, and in that case the copy comes from the **HIPAA compliance** card in the Claude Console, downloaded after acceptance. The exception is an organization in which any workspace has a customer-managed encryption key, because Anthropic might not email the record there.